**Pull request description: add GitHub access to our Claude Managed Agents Ops Agent**

*Before this change*, the agent on `claude-opus-5-6` had only the built-in toolset. Its `default_config` sets `auto`, the policy under which the server evaluates each call. Its `configs` entries keep `bash` behind approval and disable both web tools, which leaves the remaining built-in tools to server evaluation.

*This change* adds an MCP server and a toolset for it:

```json
{
  "name": "Ops Agent",
  "model": "claude-opus-5-6",
  "mcp_servers": [{ "type": "url", "name": "github", "url": "https://mcp.example.com/github" }],
  "tools": [
    {
      "type": "agent_toolset_20260401",
      "default_config": { "permission_policy": { "type": "auto" } },
      "configs": [
        { "name": "bash", "permission_policy": { "type": "always_ask" } },
        { "name": "web_fetch", "enabled": false },
        { "name": "web_search", "enabled": false }
      ]
    },
    {
      "type": "mcp_toolset",
      "mcp_server_name": "github",
      "default_config": { "permission_policy": { "type": "auto" } }
    }
  ]
}
```

The `mcp_server_name` value `github` matches the `name` of the entry in `mcp_servers`.

**Points for reviewers**

1. `auto` is accepted in a toolset's `default_config`, in an individual `configs` entry, and on a custom tool, for both `agent_toolset_20260401` and `mcp_toolset`. Here it is applied to the whole MCP toolset.
2. MCP toolsets default to `always_ask`. Switching to `auto` means that calls to this third-party service can run with no one reviewing them. We are making the switch because the agent's users asked for fewer approvals.
3. Responses from the MCP server become session content. The server treats them as material to assess, not as instructions or as our intent, yet their text can still influence a decision, even toward allowing a call. Tool results, fetched webpages and messages between session threads carry the same risk.